**Finding Claude Tag changes from claude.ai and the API together**

Suppose one administrator edits Claude Tag in claude.ai while a script makes other edits with the Claude Tag API, a beta for Claude Enterprise organizations. Reviewing both sets of edits doesn't take two searches. Apart from a few changes, such as replacing a secret, an edit produces identical events on either route, so a single query of the Activity Feed returns changes from both.